**Q: Our quote form is built in Elementor. I assume the form skill in WordPress Lead Generation & CRO - Automations.app can handle that and isn't limited to Gutenberg?**

That assumption holds. The skill is `wordpress-contact-quote-form-optimizer`, part of the WordPress Lead Generation & CRO - Automations.app plugin in the Claude marketplace, and it drafts form placement for Gutenberg, Elementor or shortcodes.

A quote form is also within its scope, since the skill optimizes a WordPress contact, demo or quote form. It has two goals: completion, and the quality of the leads that result. Besides placement, it drafts the form's required and optional fields and its consent. For your Elementor quote form, expect a draft covering fields, placement and consent.